The v2 MCP client runtime in Claude Code checks the issuer during an OAuth sign-in to a Model Context Protocol server. If the authorization response names an unexpected issuer, Claude Code fails the sign-in. Claude Code v2.1.323 or later connects only through this runtime. The check applies outside compatibility mode. In that mode, which you start with `MCP_SDK_GENERATION=v1`, the sign-in continues despite the unexpected issuer and can complete during an authorization server mix-up attack.